The owner of a tabletop-game companion app wants hours-long campaigns to continue without writing his own summarizer. He learns that the Claude Messages API can condense old turns for him, and he wonders why setup involves an extra header that his ordinary requests never needed.

That extra piece is a beta header. On Claude Platform, beta headers open up experimental features and new model capabilities before those become part of the standard API. Threshold compaction, which summarizes older context automatically when the conversation reaches a token threshold, is still in beta on select models, Claude Haiku 5.5 among them.

For his app, this means sending `compact-2026-01-12` as the beta header on Messages API requests. He also adds a `compact_20260112` edit to `context_management.edits`, which turns the behavior on with a default trigger of 150,000 input tokens.